**Why a sub-agent can land on a different Bedrock prefix**

A sub-agent in Claude Desktop on 3P, the app's third-party inference deployment, may run on an Amazon Bedrock inference profile whose prefix differs from that of its session. Suppose the session runs on a `us.` profile, the sub-agent requests a model with the tier alias `opus`, and the account lists no `us.` profile for that model: another profile for the model gets used. This switch can occur when the administrator has not set a list in `inferenceModels`.